Dmitri is writing a dashboard client for the email agent demo (anthropics/claude-agent-sdk-demos repository) and polls the server every few seconds to see whether data changed or a new panel should appear.

Polling is unnecessary, because the demo's UI State and Components System pushes both events from server to client over WebSocket. When stored UI state is updated, the server sends `ui_state_update`. When there is a component instance to render, it sends `component_instance`:

```typescript
// State updated
{
  type: 'ui_state_update',
  stateId: string,
  data: any
}

// Component instance to render
{
  type: 'component_instance',
  instance: ComponentInstance,
  sessionId: string
}
```

Dmitri's handler can branch on `type`. For the first message, `stateId` identifies the state and `data` carries its content. For the second, `instance` describes what to draw and arrives with a `sessionId`.